**Making a migration checklist so a teammate can flip our OpenAI client over to Claude for a trial. What belongs on it?**

Start from an official OpenAI SDK, which Anthropic's OpenAI SDK compatibility layer requires. Then list three edits and one conditional step:

1. Set the base URL to `https://api.anthropic.com/v1/`.
2. Remove the OpenAI key and supply a Developer API key from the Claude Console.
3. Put a Claude model name, such as `claude-opus-5-6`, in the request.
4. Check the key type. A personal or service account key that is scoped to the organization also needs the `anthropic-workspace-id` header on every request.

For step 4, your teammate doesn't have to add the header call by call. Setting it once as a default header on the client covers every request.